Inline agents, in Claude Managed Agents (beta), are subagents that a coordinator defines for itself instead of picking from its roster of stored agents. The setting `subagents.inline_agents` in a `multiagent_20261001` block governs them and is on by default. Every inline agent runs on the coordinator's model and has all of the coordinator's tools. A coordinator created with `model="claude-opus-5-6"`, for instance, gets inline agents on that same model. Setting the member to `{"type": "disabled"}` removes the ability.